**`claude gateway --config`**

The command `claude gateway --config` starts the Claude apps gateway and tells it which YAML configuration file to load:

```bash
claude gateway --config /path/to/gateway.yaml
```

The gateway reads that file exactly once, at startup. A gateway that is already running doesn't read it again, so an edit to `gateway.yaml` has no effect on the process until the gateway is started anew with the changed file.